The Files API changes the memory recommendation for a self-hosted Claude Managed Agents server under heavy dynamic workflow load. Dynamic workflows (beta) are background runs of an agent-written script that starts many agents. When runs often approach 128 concurrent workflow agents, the per-server maximum with the default `scheduler.max_concurrent_turns`, the base size is 4 vCPUs and 8 GiB of memory. Using the Files API adds 1 GiB, which brings each server to 9 GiB.